**Q: I've configured Claude Tag for plenty of Slack channels. How do I attach a bundle to one particular group DM, or switch Claude off in just that one?**

You can't do either. A group DM, a Slack direct message among several people, has no Claude Tag scope of its own. That leaves nowhere to attach a bundle to a single group DM and no switch to turn Claude off in a single one. You control every group DM in a workspace together.

For access, Claude in a group DM works with the bundles, instructions, and repositories set on the workspace's page and on your organization's **Slack** page in the Claude Tag admin settings. To change what Claude reaches in group DMs, change those pages.